**Surely asking Claude to "summarize in bullet points" is enough for contracts and financial documents?**

Not necessarily. The Claude Cookbook summarization guide tries this on a sublease agreement with `claude-sonnet-5-5`, using the prompt "Summarize the following text in bullet points. Focus on the main ideas and key details:". It gets a simple summary back, but it cautions that this basic approach may not capture all the nuances needed for legal or financial documents.

The guide treats the bullet-point prompt as a first attempt to improve on. Its next step is multi-shot prompting, which means adding examples of summarized documents to the prompt, and more advanced techniques follow after that.